**A confusing 404 after switching accounts**

Marcus consults for two companies and follows a Claude Code session on his desktop from his phone. One morning he signed the desktop in to the second client's organization. That afternoon the session failed with an HTTP 404, and he lost an hour suspecting his network.

He was using Remote Control, the Claude Code feature that connects phones and claude.ai/code to a session running on a computer, and the account switch was the real cause. Claude Code 2.1.234 (August 17, 2026) changed how this surfaces. Signing the computer in to a different claude.ai account or organization began stopping the running Remote Control session within seconds and saying why, instead of producing a misleading HTTP 404 hours later.

On that version or later, Marcus should expect the running session to stop when he switches, so he finishes remote work first.